A middle-school teacher who runs an after-school chess group wants something on paper to hand a student after a tournament loss, so the two of them can sit down and go through it together. The Chess Analysis plugin for Claude fits that need. According to its listing in the Claude marketplace, once a finished game is pasted in, Claude has the Stockfish chess engine check every move, explains the blunders along with the stronger moves, and gives the user a page to print. The listing says that printed page carries boards and a chart. The teacher therefore gets two things from one pasted game: the written explanation of what went wrong and what would have been better, and a sheet for the student to keep.